**Q: How does Claude Haiku 4.5 find out how big its context window is? Is there a request parameter I'm missing?**

There is no parameter to set. Claude Haiku 4.5 and Claude Sonnet 4.5 are the only models with context awareness, meaning they track their remaining context window during a conversation. For these two models, the Claude API places the total window size in the system prompt of every request:

```xml
<budget:token_budget>200000</budget:token_budget>
```

The number equals the context window available to the request, which is 200k tokens on both models. The API injects the tag, and you never send it yourself. No other model receives it; those can get an explicit budget through task budgets (beta) where supported. Claude Sonnet 4.5 is retired on Anthropic-operated platforms, while partner-operated platforms set their own retirement schedules.